Dmitri deletes a Claude Code background session, watches its row vanish, and sees this line:

```text
worktree kept because session <id> also uses it
```

He wanted the disk space back and wonders why the folder is still there.

The message means a second session shares that worktree, the isolated git checkout where edits are made. The session he deleted is out of the list, but the worktree remains on disk with its uncommitted changes intact. This can happen whether he deleted through agent view (`claude agents`, research preview) or with `claude rm`.

To get rid of the folder, he lets the other session finish. Next he commits and pushes anything worth keeping. Finally he deletes that other session too, with `Ctrl+X` twice on its row or `claude rm <id>`.